**Troubleshooting: common mix-ups in Claude Managed Agents**

**"I looked for `task_budget` to cap my session's spending."**
That is a different feature. The Messages API's `task_budget` is an advisory allowance measured in tokens, which the model uses for pacing inside one agentic loop. A hard limit on one Managed Agents session comes from a session budget, which is denominated in dollars and enforced by the platform. Set `budget` when creating the session, and give the amount in cents: `"500"` is $5.

**"I want to start a session without defining an agent."**
This is not possible. An agent is the persisted, versioned configuration that sessions reference by ID. Create it once first, then pass its ID whenever you start a session.

**"I can't tell where my MCP server goes."**
An agent has two relevant optional arrays. The connection to the server is declared in `mcp_servers`. The `tools` array is where the MCP toolset goes, alongside the agent toolset and any custom tools.

**"How many skills can I attach?"**
The optional `skills` array on the agent accepts skill references up to a maximum of 500. A longer list exceeds the limit and needs trimming.

**"I can't find a setting for subagents or the advisor."**
Both are configured through the agent's optional `multiagent` object, which also covers dynamic workflows.

**"My teammates and I keep editing agent definitions and want them tracked."**
Move the agent and environment definitions into version-controlled files and sync them with the CLI command `ant apply`. This is the recommended workflow, and the command can be run by a person or by CI.